Before recommending a way to build and deploy data apps from a chat, a team lead named Tobias wants to know exactly which actions Claude would be given. His checklist includes seeing an app's logs, stopping an app and removing one.

The Plotly Cloud plugin for Claude, which builds Plotly Dash apps and deploys them to Plotly Cloud, lists nine tools in the Claude marketplace:

```
authenticate
create_app
delete_app
get_app_logs
get_app_status
get_app_thumbnail
list_apps
publish_app
stop_app
```

Going by the names, his three items match `get_app_logs`, `stop_app` and `delete_app`. The remaining six are `authenticate`, `create_app`, `publish_app`, `list_apps`, `get_app_status` and `get_app_thumbnail`. Tobias can compare these nine with what the listing says the plugin does, which is to let Claude create, deploy and manage interactive Dash data apps from the chat.